The `ending_at` field on a row returned by `GET /v1/organizations/analytics/usage`, the Claude API's beta token usage endpoint, marks the end of the period that the row covers. It is exclusive and formatted as an RFC 3339 UTC timestamp. If a time-bucket width is set, it equals the end of that row's bucket. Otherwise it is the requested `ending_at` rounded down to the hour, since a report without buckets covers whole hours. When the request omits `ending_at`, the value rounded down is the earlier of now and `starting_at` plus 31 days.